**Allowing Remote Control when managed settings came from the HIPAA example**

Turning on the **Remote Control** toggle is only part of the work for a Claude Enterprise organization under the unified HIPAA configuration. Managed settings based on the `settings-hipaa.json` example contain a key, set to `true`, that the administrator needs to take out. Two places deserve a check: the managed settings themselves, and server-managed settings if the key was copied into them. Developers then restart Claude Code, which is how it picks up the new setup. The key to look for is `disableRemoteControl`.